`command grep -ra` runs the system `grep` in Claude Code's Bash tool. It matters because, by default on macOS, Linux, and WSL, plain `grep` in Claude's shell is an embedded `ugrep`, which leaves binary and gitignored files out of a recursive search. When Claude's `grep` finds no matches for text you know is there, it may have skipped the file. Ask Claude to use this form to search those files:

```
command grep -ra
```